**Is Claude's batch API still a beta thing limited to a few models? And where can I use it?**

It's a stable feature, and all active Claude models support it. The Message Batches API, which processes Messages requests asynchronously at half the standard price, works with models such as `claude-fable-5-2`, `claude-opus-5-6`, `claude-sonnet-5-6`, `claude-haiku-5-5` and `claude-haiku-4-5-20251001`.

Three platforms offer it, each with stable status:

- Claude API
- Claude Platform on AWS
- Claude Models on Google Cloud (Anthropic managed)

For Google Cloud, note the qualifier: the stable listing is for the Anthropic-managed offering.